The `/validate-data` skill, part of the data plugin in Anthropic's knowledge-work-plugins repository on GitHub, contains a pre-delivery QA checklist. It is meant to be worked through before any analysis goes to stakeholders. The checklist has four groups of items: data quality checks, calculation checks, reasonableness checks and presentation checks. Together they cover the input data, the arithmetic and SQL logic, the plausibility of the results, and the way the findings are displayed.